The root REVIEW.md file on a repository's default branch carries three kinds of team-written instruction that local code reviews in Claude Code follow: severity guidance, skipped paths, and extra checks. Anthropic's changelog entry of Nov 30, 2026 gives the reason for following them, which is that the reviews "check for what your team cares about."